**Q: They sent me an official-looking Anthropic stock certificate with my name on it. Doesn't that prove the investment is real?**

No, it points the other way. Anthropic does not issue stock certificates to the general public, so anyone handing you one is very likely engaged in fraud. Scammers regularly run fraudulent schemes that falsely claim access to prominent private technology companies, and in some cases they produce fake certificates as supposed evidence of your investment. Anthropic encourages extreme caution with this type of outreach. If you think you have been targeted, consider contacting local law enforcement or your securities regulator. In the United States, suspected fraud can be reported to the Securities and Exchange Commission (SEC).